**The `ce-project-tags-2026-10-09` beta header**

`ce-project-tags-2026-10-09` is the `anthropic-beta` value that every request to Update Project Tags, in Claude's Admin API, must include:

```
anthropic-beta: ce-project-tags-2026-10-09
```

The SDKs and the `ant` CLI add this header on their own. Leaving it out makes the endpoint return `404`. The same `404` comes back for an organization that doesn't have access to project tags, a beta for eligible Claude Enterprise organizations.